**Exercise set: predict the output of a project cost report**

The setting is a Claude Enterprise organization using the beta Usage and Cost Analytics API reports by claude.ai project and project tag (a key and value on a project). Here is one entry of the response's `data` list, with `group` shortened:

```json
{
  "starting_at": "2026-11-01T00:00:00Z",
  "ending_at": "2026-12-01T00:00:00Z",
  "group": {
    "claude_project_id": "claude_proj_01KGp4eZNug9ri4kE35RSppq",
    "tags": {"claude_project": {"cost_code": "CC-4410"}}
  },
  "cost": {
    "currency": "USD",
    "amount": "86400.000000",
    "list_amount": "96000.000000",
    "requests": 3120
  }
}
```

With the Python SDK, `rows` holds the report and this loop prints it:

```python
for row in rows:
    tags = row.group.tags or {}
    cost_code = tags.get("claude_project", {}).get("cost_code")
    print(f"{row.group.claude_project_id}, {cost_code}: {row.cost.amount}")
```

**1. What does the loop print for this row?**
`claude_proj_01KGp4eZNug9ri4kE35RSppq, CC-4410: 86400.000000`. The amount is in cents, so it is $864.

**2. The month also has a $300 project tagged `CC-4410`, a $150 project with no value, and $500 of usage in no project. Which rows result from grouping by the tag alone?**
Two rows result. The projects sharing `CC-4410` merge into $1,164, and the other two amounts merge into a $650 `null` row.

**3. In December, the $864 project is retagged with a new code. What does November's report show afterward?**
It still shows `CC-4410`, because usage is attributed to the value in place when the usage occurred. Removing the tag wouldn't move it either.

**4. A chat outside any project carries a cost code tag. Under which value does its usage appear?**
It appears under `null`. These reports use only the tags on the project itself.